**I'm new to plugins and not sure how to phrase things. What would I actually type to Claude to use WeInc's Copy Any Design?**

Short, ordinary requests are what WeInc's listing suggests. It gives five examples of things to ask Claude when using the Copy Any Design plugin:

- "Copy this website's design for my bakery"
- "Screenshot to website"
- "Make it closer to the original"
- "Use my own photos"
- "Rebuild my website on WeInc"

For a request like the first or second, you share a link to a public page or a screenshot of the design you want. The last example is for a site that already belongs to you, and there your own words and pictures are kept once WeInc confirms that the site is yours.